Rule events for a Claude Tag Bundle credential are the Activity Feed events `ccr_agent_proxy_rule_created` and `ccr_agent_proxy_rule_updated`, recorded when a credential is added or when its hosts or paths change. They have the same fields as the rule events of a domain entry: `hosts`, `ports`, `methods`, `hosts_truncated`, `ports_truncated`, `path_pattern_count` and `action`. In event names, "proxy rule" covers both domain entries and the hosts and paths that get a Bundle credential. The Claude Tag API (beta) is available to Claude Enterprise organizations only.